Two rules stand in Fatima's way as she deploys Claude Desktop on 3P at a manufacturer. The network policy blocks redirects to `localhost` and `127.0.0.1`, and a Conditional Access policy blocks device-code authentication. She has drafted exception requests for both.

She doesn't need either exception if sign-in runs through the OS identity broker, the operating system's built-in Microsoft sign-in component on Windows and macOS. The operating system shows its own account picker and the broker issues the token, with nothing opening in a browser. That removes the need for a loopback redirect on the device. Conditional Access policies that block the device-code flow don't affect the broker either.

For the company's Amazon Bedrock proxy, Fatima sets `inferenceIdpAuthFlow` to `broker`, with an `issuer` of the form `https://login.microsoftonline.com/TENANT_ID/v2.0`. This works with commercial and Microsoft 365 GCC tenants only.